**Building a text block and an always-allow policy: Go v2 next to C# v13**

Claude API version `2026-10-21` arrives in Go as SDK v2 and in C# as version 13 of the `Anthropic` package. Both releases stop asking you to fill in a required `Type` that has only one possible value. Two beta Managed Agents types show how each language handles this.

*A text block.* `BetaManagedAgentsTextBlockType` no longer exists in either SDK, so a line that sets `Type` from it has to go. In Go, the omitted field marshals as its one value:

```go
anthropic.BetaManagedAgentsTextBlockParam{
	Text: "Hello Claude!",
}
```

In C#, `Type` is now a `JsonElement` that the constructor fills in, the same arrangement that `TextBlockParam.Type` already had. The class has one required property left, so it also gains a constructor that accepts it. Either line is valid:

```csharp
new BetaManagedAgentsTextBlock { Text = "Hello Claude!" };
new BetaManagedAgentsTextBlock("Hello Claude!");
```

*An always-allow policy.* This type has nothing left to set once `Type` is fixed. C# builds a class with no remaining required property through an empty constructor:

```csharp
new BetaManagedAgentsAlwaysAllowPolicy();
```

Go gives a constructor function to every struct whose only field was that `Type`, here `NewBetaManagedAgentsAlwaysAllowPolicyParam()`. When the struct is a member of a union, a pointer to the empty struct is accepted as well:

```go
OfAlwaysAllow: &anthropic.BetaManagedAgentsAlwaysAllowPolicyParam{}
```

In C#, expect nearly all of these edits under `Anthropic.Models.Beta`, in `Agents`, `DeploymentRuns`, `Deployments`, `Dreams`, `Environments`, `MemoryStores`, `Sessions`, `UserProfiles`, and `Vaults`. For Go code that reads such a field from a response, the removed constants give way to a comparison with the string value.